**Troubleshooting: customer postmortem drafts in Claude Cowork**

*The draft reads like an engineering retro.* Check whether the prompt says who the document is for. Naming the audience up front, as in "Draft the customer-facing incident review", shifts the register toward the document that customer success managers (CSMs) forward.

*Too many deploys and tickets show up as suspects.* The prompt probably lacks a time range. Ask for tickets from the impact window and deploys from the prior 24 hours. Bounding both by the incident timestamps keeps the suspect list short and relevant.

*The structure or the apology doesn't sound like your brand.* Put a past incident review that you were proud of into the working folder. Claude matches its structure and the apology tone your brand uses.

*Claude isn't using your template.* Confirm the working folder setup. The customer-postmortem template, the war-room export and the ticket CSV belong together in one folder, and Claude needs access to that folder in the Claude desktop app. Claude reads the template from there and writes the draft back to the same place. Create a project from the folder so the template stays attached.

*A scheduled run left no draft in a folder on your computer.* A Claude Cowork scheduled task can use a local folder only when Claude can access it. At the scheduled time, the computer has to be on and awake, and the Claude desktop app has to be open. Check whether the machine was off or asleep, or the app was closed.